**Every MCP tunnel access token belongs to exactly one tunnel, right? So why is `tunnel_id` missing from some token creation events?**

Not every token is tied to one tunnel. In the Compliance API feed at `GET /v1/compliance/activities`, the `tunnel_token_minted` activity records that an access token for MCP (Model Context Protocol) tunnels was created. It identifies the token by `token_id` and may include a `token_name`, which is optional.

`tunnel_id` is optional as well. When present, it is the id of the one tunnel the token is limited to. For a token that is not limited to a single tunnel, the field is absent, which explains the records you are seeing.